No IAM action on Claude Platform on AWS is named after a thread, a credential or a single memory, so a policy author has to look one level up. Reading something nested inside a Claude Managed Agents session, vault or memory store with `GET` takes `GetSession`, `GetVault` or `GetMemoryStore`. Changing or removing a nested item with `POST` or `DELETE` counts as modifying the parent and takes `UpdateSession`, `UpdateVault` or `UpdateMemoryStore`.